**Automatic caching is not universal**

Automatic prompt caching, in which a top-level `cache_control` field lets the system place the breakpoint, is missing from some Claude models and platforms. Those targets reject the top-level field. Caching on them relies solely on explicit markers attached to content blocks, such as this one on a system block:

```json
"system": [
  {"type": "text", "text": "<shared prompt>", "cache_control": {"type": "ephemeral"}}
]
```